After a release meant to speed up a recipe-coaching chat, some replies arrive slower than before. The logs show no errors. The slow turns tend to follow long pauses while users cook.

The release added a message thread on the Claude API, so calls after the first send only new messages. A thread can fail silently. When a continue, meaning a follow-up call on the thread, can't go on, the whole conversation is sent again, and that is slower than having no thread at all. An SDK helper may perform this resend, or drop the thread, without any error reaching application code.

Clean logs therefore say nothing about whether the thread works. The developer should count large requests after each conversation's first, using request bytes. The cooking pauses deserve a check as well, since threads suit gaps shorter than a thread lasts.